**Finding and archiving threads in a Managed Agents session**

Archiving a single thread in the Claude Managed Agents beta Sessions API is done with `POST /v1/sessions/{session_id}/threads/{thread_id}/archive`, the operation called Archive Session Thread. To look at that thread instead, send `GET /v1/sessions/{session_id}/threads/{thread_id}`, which is Get Session Thread. For the session's list of threads, leave off the thread ID and request `GET /v1/sessions/{session_id}/threads`, named List Session Threads.